Lovable, the app building platform powered by Claude, is available for purchase through the Claude Marketplace. An organization that already has an Anthropic commitment can apply it to buying Lovable there. Under "How to buy Lovable", the listing also invites prospective buyers to get in touch: "Contact our team to find the right path for your organization."